The 1-hour prompt cache, the longer alternative to the default 5-minute duration, lowered the cost of tasks with long commands by about 20–25 percent in Anthropic's testing with Claude Opus 5.6. It has a cost of its own, because writes to the 1-hour cache are more expensive. Choose the cache duration that fits your workload.